**Recipe: try a shorter JWT lifetime on a Claude Tag credential, then undo it**

*Needs:* a Claude Enterprise organization (the Claude Tag API is in beta and restricted to these), the Anthropic Python SDK, a Bundle ID, and a key in `private-key.pem`.

**1. Create the credential.** The `capp_` string is the Bundle ID.

```python
from pathlib import Path

import anthropic

client = anthropic.Anthropic()

credential = client.beta.organization.claude_tag.bundles.credentials.create(
    "capp_011CZkZjLP1cWxj5EtMmdgbq",
    display_name="Customer records",
    allowed_hosts=["crm.example.com"],
    auth={
        "type": "oauth2_jwt_bearer",
        "private_key": Path("private-key.pem").read_text(),
        "token_endpoint": "https://login.example.com/oauth2/token",
        "issuer": "crm-client",
        "audience": "https://login.example.com",
    },
)

print(credential.id)
```

This type implements the RFC 7523 exchange. Claude Tag creates an RS256-signed JSON Web Token (JWT), swaps it at `token_endpoint` for an access token, and places that token in `Authorization`. No lifetime was given, so the JWT is valid for 300 seconds.

**2. Shorten the lifetime.** Use the printed ID in `POST /credentials/{credential_id}` with this body:

```json
{
  "auth": {
    "type": "oauth2_jwt_bearer",
    "private_key": "PEM_TEXT",
    "jwt_lifetime_seconds": 60
  }
}
```

The value is an integer. The key has to come along, because altering any `auth` setting without the secret returns `400` with `credential_auth_required`; `scope` and `token_endpoint` are other examples of such settings. Whatever key is sent overwrites the stored key, so send the current one unless a rotation is intended. `issuer`, `audience` and `token_endpoint` survive, since this type changes only the `auth` fields in the request.

**3. Undo it.** Repeat the request with `"jwt_lifetime_seconds": null`, which resets the optional field.

*Variation:* a `gcp_service_account_key` credential updates field by field in the same manner, with `key` as its secret.